A second-year graduate student has a committee meeting coming up and wonders what she would actually have in hand after a structured planning process for her thesis. The scientific-problem-selection skill, a conversational framework in the bio-research plugin of Anthropic's knowledge-work-plugins GitHub repository, lists five outcomes it expects immediately after a scientist completes its workflow. The first is a clear project vision, and the second is an honest risk assessment. Contingency plans come third, followed by communication materials that are ready to use. The fifth is confidence in the choice of problem. The workflow runs through nine skills, from Intuition Pumps, which generate ideas, to the Meta-Framework, which orchestrates the whole sequence. For graduate students, the skill suggests focusing on Skills 1-3 and Skill 9 over 2-4 weeks. The five items are the skill's own stated expectations.